Marisol runs a small plumbing company, and her two office staff cannot keep up with the phone while also scheduling jobs. She already works in Claude every day and wonders whether she could set up software that talks to callers without leaving that conversation.

The ThunderPhone connector, listed in the Claude marketplace on claude.com, addresses this. ThunderPhone is a voice AI platform for phone agents, which are AI programs that answer and place real calls. The connector gives Claude access to the user's ThunderPhone workspace, so Marisol can build, test and run AI phone agents from Claude. The listing names the work this covers: creating agents, getting numbers, placing calls, running test suites and campaigns, and reviewing recordings and transcripts. She adds it through the "Add to Claude" link on the ThunderPhone listing.